A Claude API request has to be acceptable to backup models that may never run. The test is whether the request, with its resolved settings, could be sent directly to each of them, and it's applied up front. Passing doesn't guarantee a retry: if a backup model can't have the request's schema enforced, the API may accept the request, skip that model and all entries after it, and return the refusal. This is how server-side fallback (beta) validates a `fallbacks` list.